**Q: Before we build on Claude Sonnet 5, I'd like to read something from Anthropic about its safety. I've never done this kind of review. What document should I start with?**

Start with the system card, which is the document that reports on the model's safety. For Claude Sonnet 5 it is at https://www.anthropic.com/claude-sonnet-5-system-card. It presents two things: the safety evaluations for the model, and the deployment decisions made for it.

Check that this is the model you intend to use, since that card is about Claude Sonnet 5 specifically. Claude Sonnet 5 is a legacy model. It is still available, but Claude Sonnet 5.6 is the current Sonnet model, and Anthropic suggests considering a migration to it.